**Linked account** is the Claude Console setting that decides who a Developer API key acts as, and with that, which type of key it is. Choosing your own name, marked **(you)**, produces a personal key. Choosing a service account, which only organization admins can do, produces a service account key. Choosing **Not linked** produces a legacy workspace key, a type that should not be used for new integrations with the Claude API.